**Values rejected by a list-only tag key**

Some tag keys for Claude projects are restricted: they take an active value from their list, or whatever value the project currently holds, and nothing else. To use a new value, put it on the list before sending the update, and reactivate an archived value in claude.ai's settings before using it. Skipping that step makes Update Project Tags, in the beta Admin API for eligible Claude Enterprise organizations, return HTTP 400 with `tag_value_not_on_list`.